Grace just started as a program manager and wants one spot in Slack to run her own work with Claude, where colleagues could drop in later if a task grows. She isn't sure how to start or which visibility to choose.

Claude Tag supports this through a channel of her own. She creates a Slack channel and adds Claude with this command:

```text
/invite @Claude
```

She should make the channel public unless the work needs to be private. A public channel lets teammates find and join the work, which matches her plan to bring others in. The visibility choice doesn't decide whether Claude remembers things there. Public or private, the channel keeps its own memory, meaning what Claude learns in the channel accumulates and later threads build on it.